Route-setting notes at a climbing gym are polished by an agent whose script uses an outside contractor's Claude key. Expecting that key to stop working, the gym's developer reaches for the quick patch of pasting in the gym's own key.

That patch is the one to avoid. The agent runs on Claude Managed Agents (beta) in a cloud sandbox with `limited` networking, where the Claude API rejects some calls. Do not replace another organization's key with an API key or access token from the session's organization, meaning the Claude organization that runs the session, including all of its workspaces.

The correct order has two steps. First, find the calls that the restrictions affect and move them out of the sandbox, before December 14, 2026. Second, if a call cannot be moved, check whether the gym can trust the organization that owns its credential, here the contractor's.